A product manager for a food delivery app has drafted a request for a notification design. It lists every feature: order updates, courier alerts, promotions. It says nothing about how fast messages must arrive, what the team can spend, what the engineers already know, or who will keep it running.

Those missing items are non-functional requirements, the qualities and limits around a system as opposed to its features. The `/architecture` skill in Anthropic's Engineering plugin advises users to include them, saying that "Latency, cost, team expertise, and maintenance burden matter as much as features."

Before running `/architecture Design the notification system for our app`, the manager should add a line on each of the four: the acceptable delay, the budget, the team's existing skills, and how much upkeep the team can carry.